# Whiteboard projects in Zoom's classic OAuth scopes

An OAuth scope names a permission that an app holds, and Zoom's classic scopes are each tied to a set of associated APIs. The Zoom plugin for Claude, a partner-built plugin in anthropics/knowledge-work-plugins, carries a reference of these pairings. For whiteboard projects, which whiteboards can be moved into and removed from, the reference shows a regular pattern: each scope comes in a user form and an account-level form ending in `:admin`, with matching API lists.

Reading is the narrowest case. The scope `whiteboard_project:read` views a user's project information, `whiteboard_project:read:admin` views the account's, and both are associated with Get a project and List all projects.

Writing is broader. Under `whiteboard_project:write` for the user and `whiteboard_project:write:admin` for the account, the same five APIs appear: Create a new project, Update project basic information, Delete a project, Move whiteboards to a project, and Remove whiteboards from a project.

Collaborators on a project have a family of their own. Get collaborators of a project sits under `whiteboard_project_collaborator:read` and `whiteboard_project_collaborator:read:admin`. Three APIs sit under `whiteboard_project_collaborator:write` and `whiteboard_project_collaborator:write:admin`: Share a project to new users, Update project collaborators, and Remove the collaborator from a project.

The pattern breaks for collaborators on an individual whiteboard, where the plugin's reference gives only admin forms. There, `whiteboard_collaborator:read:admin` covers Get collaborators of a whiteboard, and `whiteboard_collaborator:write:admin` covers updating whiteboard collaborators, sharing a whiteboard to new users or team chat channels, and removing a collaborator from a whiteboard.